The message bus pattern, in which agents subscribe to topics and a router delivers matching messages, is the one that Anthropic's post on multi-agent coordination patterns (April 10, 2026) advises choosing over shared state when agents react to events in a pipeline. The stated reason is that the pattern is efficient at routing events to capable agents. As an illustrative example, the post uses a security operations system that processes alerts stage by stage, with each event triggering the next.